**The "post nothing" instruction in a Claude Tag routine**

A Claude Tag routine, a task that Claude runs on a schedule and reports in a channel, can be told to stay silent when there is no news. Adding a line such as "If nothing needs attention, post nothing." to the setup message does this. On a quiet day the routine then posts nothing, so a post from it always means there is something to look at.